**Installing a plugin that administrators have offered**

Suppose administrators in a Claude for Government organization have made a plugin available, and a user wants its skills or slash commands in Claude Desktop. The user selects **Plugins** in the sidebar, finds the plugin among those the administrators provide, and opens it. One click finishes the installation, and the button to click is **Add**. Before Claude Desktop 19.9903.0, the user selects **Discover** on that page first to see the administrators' plugins.